Code that builds its opening events dynamically sometimes ends up with none to send. For a Claude Managed Agents (beta) session, that case needs no special branch at creation, because an empty list counts as though the optional field had been omitted. The consequence is that the agent loop does not start in that call, and the application has to send a user event later to begin work. Starting at creation happens only when `initial_events` is non-empty.